# How to Write a Claude Tag Task That Closes

When you tag Claude in from Slack with Claude Tag, each task runs in its own thread, and the thread closes when someone can confirm that the work is done. A task with no verifiable end state yields an open-ended report, and the thread stays open while you decide what to do with it.

**1. Put the outcome in the first sentence.** Name the result, not the activity, and let Claude work out the steps. "Post the project status and tag me when it's up" ends in a state that Claude can verify. "Look at this" does not.

**2. Link the background.** Claude reads the thread you tag it in, can search the workspace's public channels, and works with the channel's connections, which are the tools an admin linked for it. Background that already lives in a thread, channel or connected tool needs only a link and one sentence of outcome:

```text
@Claude take over the bug in the thread linked above. Fix it and open a draft PR.
```

**3. Add constraints when a mistake would be costly to undo.** Name the rules the change must respect, the checks that count as verification, and what the work must not touch:

```text
@Claude migrate the export config to the new schema. Hard rules: no behavior change, don't touch the billing module, and every old config key keeps working as an alias. Done means the full test suite passes, not only the export tests.
```

Constraints like these steer Claude but do not prevent an action. Anything Claude must not do has to be enforced outside the conversation, for example with repository permissions or branch protection rules.